**Ticket 1 in the "Basic workflows" routing output**

Ticket 1 in the published output of the Claude Cookbook recipe "Basic workflows" (December 19, 2024) had the subject "Can't access my account". The customer reported an 'invalid password' error and called the matter urgent. In that recorded run, the Python routing example, which picks one of four team prompts per ticket, selected "account" rather than "technical". The printed reasoning stated: "While there might be technical aspects involved, the primary concern is account access restoration." The result comes from a sample implementation that is not production code.